**Two teams here: one authors skills, the other configures agents in Claude Managed Agents. Where does the handoff happen?**

The handoff is the skill's ID. The authoring team works in the Skills API under `/v1/skills`, where a custom skill and its versions are created, listed, fetched and deleted. The agent team works in the agent definition, adding that Skills API ID to the `skills` array of `agents.create()` with `type` set to `"custom"`. In the Python SDK:

```python
agent = client.beta.agents.create(
    name="Financial Agent",
    model="claude-opus-5-6",
    system="You are a financial analysis agent.",
    skills=[
        {"type": "custom", "skill_id": "skill_abc123", "version": "latest"},
    ]
)
```

Here `skill_abc123` is the ID that comes from the Skills API. The `version` field is optional and defaults to `"latest"`, so the teams should agree on whether the agent names a specific version number.